During a big match, a sports recap site sees its quick-turnaround requests fail with `429` errors. The dashboard that the developer built tracks the organization's ordinary Claude API limits, and it shows room to spare. The failing requests are the ones sent to Claude Opus 5.5 with `speed: "fast"`.

That setting enables fast mode, which has a dedicated rate limit separate from the standard rate limits. Headroom on the standard limits says nothing about it. When requests exceed the fast mode rate limit, the API answers with a `429` error and a `retry-after` header stating when capacity is available. The site can read that header to time its next attempt instead of guessing at a delay.

One platform works differently: on Claude Models on Google Cloud (Google managed), Google Cloud manages rate limits and quotas.